Budgeting for a drawing-index assistant, an architecture firm's developer left out servers altogether, on the assumption that Claude would rename files and run commands on a machine at Anthropic.

That line has to go back in. The Claude API bash tool (`bash_20250124`) and text editor tool (`text_editor_20250728`) fit the job, but both are client-executed. A turn has three steps: Claude returns a `tool_use` block describing the action, the firm's code performs it locally, and the code sends back a `tool_result` with the outcome.

Because the API is stateless, the shell session and the filesystem that persist between turns are maintained by the application. Anthropic hosts no sandbox for client-side tools either. If commands should run in a container or a virtual machine, the firm hosts it, and isolation matters here since bash commands are untrusted model output.